`new Client()`, called without arguments, is the default way to construct the `Anthropic\Client` class in the Anthropic PHP SDK. It resolves credentials from the environment: `ANTHROPIC_API_KEY`, or `ANTHROPIC_AUTH_TOKEN`, or a profile created by the CLI command `ant auth login`. For local development, including work with Claude Managed Agents, this form is preferred over hardcoding a key.

```php
use Anthropic\Client;

$client = new Client();
```